Returning tool output to Claude in a user message with nothing but `tool_result` blocks leaves the current assistant turn open. Every other kind of user message, such as a typed follow-up question, opens a new one. With a `thinking_turns` value of 1, ending a request on such a turn-opening message removes the thinking of each previous assistant turn. These counting rules govern the `keep` option of thinking block clearing (`clear_thinking_20251015`), part of the Claude API's context editing beta.